**`structuredContent` on a custom tool result**

`structuredContent` is an optional JSON object that a custom tool's result can carry in the Claude Agent SDK. It is separate from the `content` array, which holds text, image and other blocks. Its purpose is to return raw values that Claude can read as exact fields, with no need to parse them out of a text string or an image. A TypeScript `tool()` handler sets it directly on the object it returns. The Python `@tool` decorator does not forward it, since it passes along only `content` and `is_error`.